**Q: What is Netomi, and how is it connected to Claude?**

Netomi is a medium-sized software company in North America that builds the AI large enterprises use to help their customers online. Anthropic's customer story on Netomi lists the Claude Platform as the product it uses. For years, Netomi's work meant the chat assistant on an airline's or a retailer's website, and that assistant reaches only a small share of the people who visit the site. Claude powers Cortex, the interface in Netomi's newer ADX Studio product where a brand's digital teams set their objectives.